**What JSON Schema do I get from a Pydantic class in Python when I use it for Claude's strict tool use? I'm curious about nullable fields with a regex.**

Take a class with `model_config = {"extra": "forbid"}` and the field `pe_license_number: str | None = Field(pattern=r"^PE-\d{5}$")`. Calling `model_json_schema()` returns this, showing only that field:

```json
{
  "additionalProperties": false,
  "properties": {
    "pe_license_number": {
      "anyOf": [
        {"pattern": "^PE-\\d{5}$", "type": "string"},
        {"type": "null"}
      ],
      "title": "Pe License Number"
    }
  }
}
```

Two translations happen. `"extra": "forbid"` turns into `"additionalProperties": false`, the setting that strict tool use in the Messages API requires on every object. `str | None` turns into `anyOf`, so the value is either a string with that pattern or null. As of October 2026, one request can hold at most 16 parameters using `anyOf` or a type array across its strict tools.